`page.search_for` is the PyMuPDF method that looks for the quoted text of a Claude API PDF citation on one page, and it may come back with no match. The Claude Cookbook's Citations notebook, written in Python for `claude-sonnet-5-5`, tests the result with `if text_instances:` before highlighting and prints a message naming the page when nothing turns up. Below, `text_to_find` is the citation's cleaned `cited_text` and `page_num` is a 0-based index.

```python
text_instances = page.search_for(text_to_find.strip())
if text_instances:
    print(f"Found cited text on page {page_num + 1}")
else:
    print(f"{text_to_find} not found on page {page_num + 1}")
```